An independent developer named Keiko wrote up an idea for changing the Model Context Protocol (MCP), submitted it, and later found it closed by the person running the relevant Working Group. She wonders whether that person had the authority and whether she can do anything about it.

SEP-2149 (MCP Group Governance and Charter Template, a Final process proposal created 2025-01-15) answers both questions. Working Group Leads drive proposals through the SEP process, where SEP stands for Specification Enhancement Proposal, until they reach resolution. They also triage SEPs within their group's scope area, and that includes closing ones that do not fit the group's roadmap. A closure must come with a documented rationale.

Keiko can read that rationale, and if she disagrees with it, she may appeal as the author to the Core Maintainers, one of MCP's org-wide contributor roles.